**Reading saved Claude instructions through the Compliance API**

Members of a Claude Enterprise organization can save standing instructions for Claude in two places. In claude.ai the setting is called **Instructions for Claude**, and in Cowork it is called **Global instructions**. The Compliance API exposes both through `GET /v1/compliance/organizations/{org_uuid}/user_preferences`, where they appear as `conversation_preferences` and `cowork_global_instructions` respectively. The endpoint is in beta, is offered only for Claude Enterprise organizations, and reports on current members of the one organization named in the path.

Although the request targets a single organization, the two values are account-level settings. A person who belongs to several Claude Enterprise organizations therefore shows identical text under each of them.

Calls authenticate with a Compliance Access Key holding the `read:compliance_user_data` scope. The `read:compliance_org_data` scope does not unlock this endpoint, and a key without the user-data scope receives 403 Forbidden.

```bash
curl --fail-with-body -sS \
  "https://api.anthropic.com/v1/compliance/organizations/91012d09-e48b-438e-a489-1bebfd8fa6f9/user_preferences" \
  -H "x-api-key: $ANTHROPIC_COMPLIANCE_ACCESS_KEY" \
  -H "anthropic-version: 2026-10-21"
```

```json
{
  "data": [
    {
      "user": {
        "id": "user_01WxYzAbCdEfGhJkMnPqRsTu",
        "email_address": "priya@example.com"
      },
      "conversation_preferences": "Keep answers brief and cite sources.",
      "cowork_global_instructions": null
    }
  ],
  "has_more": false,
  "next_page": null
}
```

Every entry in `data` pairs a `user` object, made of `id` and `email_address`, with the two instruction fields. In this response Priya has text saved in claude.ai, while her Cowork value is `null`.